`withAllowedCallers()`, like `with()` and similar setters in v1 of the Claude API PHP SDK (API version `2026-10-21`), accepts an enum case or that case's value. What it stores has changed: v1 keeps the value, matching what the property types already declare, while earlier versions kept a case exactly as passed. Objects built from a response are unchanged, and the SDK sends the same JSON. Comparing a stored property with a case is now false and throws nothing.

```php
$tool = CodeExecutionTool20250825::with(allowedCallers: [AllowedCaller::DIRECT]);
// v1: $tool->allowedCallers holds AllowedCaller::DIRECT->value
```